Efficacy numbers, safety warnings and approval dates are the key claims in a drug competitive map that carry a link, written inline as `[claim text](source_url)`. No URL may be made up, so each `source_url` comes straight from the findings. A figure drawn from licensed data gets a numbered entry in the Sources list instead, and the surrounding text identifies it as licensed. These are the citation rules of the synthesis phase in asset-comps, a workflow in the `anthropics/life-sciences` GitHub repository.